**My understanding is that with the Granola plugin I can ask one question covering many meetings, and Claude tells me which meetings the answer came from. Is that right?**

Yes. The Granola listing in the Claude Marketplace puts it this way: "Ask questions across your meetings and Claude finds the answer, citing the meetings it came from." A question doesn't have to point at a single call. The listing's own example is "Where do things stand with Acme across all our calls?", which spans every call with one company. The citations tell you which meetings to open if you want to check the answer. Full meeting history requires a Granola Business or Enterprise plan.